**An activity feed without parsing git's text**

Kenji manages releases and wants a feed showing what his team's coding agent did in the repository. The agent uses the TypeScript Agent SDK, and his regular expressions over terminal output keep breaking.

`BashOutput`, the `Bash` tool's result, has an optional `gitOperation` object with four optional parts. `commit` gives a `sha` and a `kind` of `committed`, `amended` or `cherry-picked`. `push` gives the `branch`. `branch` gives a `ref` and an `action` of `merged` or `rebased`. `pr` gives a `number`, an optional `url`, and an `action` of `created`, `edited`, `merged`, `commented`, `closed`, `reopened`, `ready`, `draft`, `auto-merge-enabled` or `auto-merge-disabled`. Claude Code reports a `gh pr reopen` command as `reopened`, which requires Agent SDK v0.3.234 or later.

```typescript
import type { BashOutput } from "@anthropic-ai/claude-agent-sdk/sdk-tools";

function feed(out: BashOutput) {
  const git = out.gitOperation;
  if (git?.commit) console.log(git.commit.kind, git.commit.sha);
  if (git?.pr) console.log(`PR #${git.pr.number} ${git.pr.action}`);
}
```